# Meeting Chat in the Zoom Meeting SDK for Windows

The GitHub repository anthropics/knowledge-work-plugins contains a partner-built Zoom plugin, a Claude plugin for planning, building and debugging Zoom integrations. One of the plugin's skills, meeting-sdk, includes a Windows C++ example at `skills/meeting-sdk/windows/examples/chat.md`. That example teaches how to send and receive meeting chat messages with the Zoom Meeting SDK.

## The chat controller

According to the example, the Meeting SDK provides its chat API through one interface, `IMeetingChatController`. The example credits this chat API with five abilities. It can send messages to all participants or to specific users, and it can receive incoming chat messages. It can apply rich text formatting, namely bold, italic, links and colors. It also handles file transfers and supports threaded conversations.

An app reaches the controller through the meeting service interface, `IMeetingService`. Calling `GetMeetingChatController()` on that service returns an `IMeetingChatController`.

## What the controller exposes

The example's architecture overview places four methods under the controller:

| Method | Role |
|---|---|
| `SetEvent(IMeetingChatCtrlEvent*)` | Registers a chat event listener |
| `GetChatMessageBuilder()` | Returns an `IChatMsgInfoBuilder` |
| `SendChatMsgTo(IChatMsgInfo*)` | Sends a message |
| `GetChatStatus()` | Listed with no parameters |

Receiving depends on `SetEvent`, which takes a listener object whose callbacks report chat events such as a newly arrived message. Sending combines two of the methods: the app gets a builder from `GetChatMessageBuilder()`, produces an `IChatMsgInfo` by calling the builder's `Build()` method, and passes the result to `SendChatMsgTo`.